The vendor behind a bakery chain's ordering system already exposes its actions, such as checking flour stock, on a remote MCP server. The chain's lone developer wants Claude to use those actions and has started writing a middle service whose only job is to talk to that server and relay calls back and forth.

That middle service is an MCP client, and Claude Platform's MCP connector makes it unnecessary. The MCP connector connects Claude to remote MCP servers so that Claude can call the tools those servers offer, and the developer does not run an MCP client of their own.

This differs from custom tools, where Claude asks for a call and the developer's code runs it and returns the result. Since the bakery's tools already live on a remote MCP server, the connector is the closer fit.